`browser_state` carries tab information from your application to the Claude API, and Claude itself never receives the block directly. It belongs to the browser use tool (`browser_toolset_20260801`), in which Claude refers to tabs by `tab_id` while your application is the source of truth for which tabs exist. The API takes the block's `tabs` list, plus any download entries in its `state_changes` field, and renders them into text. That rendered text is what Claude reads.